**Zoom Video SDK REST API base URL**

The Zoom Video SDK REST API has the base URL `https://api.zoom.us/v2`, according to the Video SDK reference in the partner-built Zoom plugin for Claude. Every endpoint path in that inventory begins with `/videosdk/`, whether it concerns sessions, recordings, storage settings or stream ingestions. The listed paths are relative to the base URL.

```
Base URL: https://api.zoom.us/v2
GET /videosdk/sessions
GET /videosdk/recordings
```